The initiating-coverage skill in Anthropic's anthropics/financial-services repository fixes number formatting for its Task 5 equity research report. Billions are written as $X.XB, for example "$2.5B", and millions as $XXXM, for example "$250M". The report always specifies YoY (year over year), QoQ (quarter over quarter) or CAGR (compound annual growth rate). Small margin changes are given in basis points, such as "500bps". Years take a suffix, "A" for actual ("2024A") and "E" for estimate ("2025E"), and comparisons use "vs." in place of "versus".